**`error_code` errors and the one-tag-per-request method**

An `error_code` error from the Claude Admin API's project tags beta describes what went wrong without saying which tag caused it. Sending the tags one at a time exposes the culprit, since the rejected request holds a single tag. The method has a cost: every request that the API accepts takes effect, so the project can end up carrying only some of the tags.